Whether you finish attaching a workspace encryption key in Terraform or in the Claude Console depends on your provider block's platform. On Claude Models on Google Cloud (Anthropic managed), Terraform applies the key resource, and you verify and attach the key in the Console. On Claude Platform on AWS, you declare the key resource and set the workspace's `external_key_id`, and attaching does the check. The Claude API uses `external_key_id` on `anthropic_workspace` too, but only after a separate apply of the key resource and validation of the key. In the Anthropic Terraform provider, that key resource is `anthropic_external_key`. Attachment is permanent.